**A number on my Claude Enterprise dashboard is low. What's the first step?**

Work out which kind of signal it is. Claude Enterprise adoption signals come in two kinds. Breadth signals show how many members use Claude and whether usage is taking hold; active members by group and members returning week over week are examples. Depth signals show how much members rely on Claude; chats per active member, skills and/or projects in use, and connector use belong here.

Once you know the kind, look where that kind of problem lives. Low breadth numbers point toward access, awareness, onboarding and expectations. Low depth numbers point toward workflow fit, governance posture or connector scope.